To handle chatbot commands and make Team Chat API lookups in one Zoom Rivet app, the multi-client example in the partner-built Zoom plugin for Claude needs two clients, and it writes one import statement for each. The client for command handling is brought in from the chatbot module:

```javascript
import { ChatbotClient } from "@zoom/rivet/chatbot";
```

The client for lookups is brought in from the Team Chat module:

```javascript
import { TeamChatClient } from "@zoom/rivet/teamchat";
```

These are the "two modules" in the title Multi-Client Pattern (Two Modules, Two Ports).